**Will our customer need to do anything in the Claude Console to bring their own encryption key for EFS? I'm planning who does what.**

They won't. On Claude Platform, a customer-held key for Enterprise Frontier Safeguards (EFS) divides the work in two.

Your customer creates a new key in their own cloud account, following the customer-managed encryption key (CMEK) guide for AWS KMS, Google Cloud KMS or Azure Key Vault, and sends you its details. They skip the guide's parts headed "In Claude" and anything about the Claude Console.

Your company, as the platform, handles those skipped parts and registers the key with Anthropic, which then uses it to encrypt certain data at rest. During the beta, speak with your Anthropic account team before you register a customer's key.